Pretraining, fine-tuning and RLHF each do a different job in building a language model such as the one underlying Claude. Pretraining is the initial training, run on a large corpus of unlabeled text. Fine-tuning continues training that pretrained model on additional data. RLHF, reinforcement learning from human feedback, trains it to behave in ways consistent with human preferences. The last two act on a model that pretraining has already produced, and they refine it so that it becomes more useful for a wide range of tasks.